**I created a memory store. How do I get my Claude Managed Agents session to use it?**

List it in the session's `resources[]` array, the same array that holds `file` and `github_repository` resources. A memory store (public beta) is a collection of text documents that persists across sessions, and its entry has the type `memory_store`. In Python:

```python
session = client.beta.sessions.create(
    agent=agent.id,
    environment_id=environment.id,
    resources=[
        {
            "type": "memory_store",
            "memory_store_id": store.id,
            "access": "read_write",
            "instructions": "User preferences and project context. Check before starting any task.",
        }
    ],
)
```

Attaching is a session call, so it uses the `managed-agents-2026-04-01` beta header, while calls on the store itself use `agent-memory-2026-07-22`. The store then appears in the session container as a directory that the agent reads and writes with file tools.